The bookkeeper for a grant-writing assistant sees a charge for Claude usage on AWS Marketplace measured in unfamiliar units. She asks the developer where the prepaid balance went and where to put a ceiling on spending.

The app moved to Claude Platform on AWS, which bills differently from a direct Anthropic account. Usage is billed through AWS Marketplace in Claude Consumption Units rather than drawn from prepaid credits, so those units are what she is seeing.

The ceiling lives somewhere else. Although the bill comes through AWS, spend limits are set in the Claude Console. The developer reaches it from the **Claude Platform on AWS** service page in the AWS Console: he assumes an IAM role with the `aws-external-anthropic:AssumeConsole` permission, selects **Admin** or **Developer**, and clicks **Sign in**.